**Explore (beta) permissions**

Explore, a beta feature on Claude Team and Enterprise plans, has three role-based permissions. Turning Explore on or off is limited to Owners and the Primary Owner, and so is viewing Explore usage. Featuring or removing artifacts on Explore is open to one more role: Admins can do it along with Owners and the Primary Owner. Users hold none of the three.